In-house counsel who manage a portfolio of matters, firm lawyers who draft briefs and do discovery, and solo practitioners who do both make up the stated audience for one of Anthropic's claude-for-legal plugins. People who do not work in litigation are redirected at the start of setup to `/legal-builder-hub:related-skills-surfacer`. The audience statement and the redirect both appear in the opening lines of the `/cold-start-interview` skill of the plugin, which is named `litigation-legal`.